A plant controller is forwarded a daily report with no covering note. Before quoting it, she needs to know which site and day it covers, whether making it changed anything in the plant's systems, and where the underlying numbers are kept.

On the short Operations page from the morning-plant-pulse skill (Claude for Manufacturing plugin), the top and bottom of the page answer these questions. The header shows the site, the production day and the generated time, along with this line: "Generated from the morning-plant-pulse run of <date>. Read-only, nothing written to any system."

The footer says where the figures live, with row counts. It also carries the placement line, which reminds readers that the short page sits alongside the full one: "The full Operations page is separate; keep both." She checks the header for scope and follows the footer to the figures.